**Q: What's the retention window for Zoom webhook events? I can't find a number.**

The Zoom plugin's Minutes Calculation for Billing guide doesn't give one. Its data retention table lists periods for the Session Quality API (30 days) and the Reports API (12 months for meetings, 1 month for participants), but the entry for webhook events reads "Store your own." Developers keep that event data themselves.

The guide's Meeting SDK example shows one way to do it, inserting each ended meeting into a database for billing:

```javascript
async function handleMeetingEnded(payload) {
  const { object } = payload;

  await db.meetings.insert({
    meetingId: object.id,
    uuid: object.uuid,
    topic: object.topic,
    hostId: object.host_id,
    startTime: object.start_time,
    endTime: object.end_time,
    durationMinutes: object.duration,
    participantCount: object.participant_count
  });
}
```